`user.define_outcome` is the event that starts an Outcome in Claude Managed Agents, a beta feature in which a separate grader agent checks the writer agent's work and sends it back for revision. With the Anthropic Python SDK, you send the event to an existing session and include the Managed Agents beta flag. `TASK` and `RUBRIC` below are strings that you write.

```python
BETAS = ["managed-agents-2026-04-01"]
client.beta.sessions.events.send(
    session.id,
    betas=BETAS,
    events=[
        {
            "type": "user.define_outcome",
            "description": TASK,
            "rubric": {"type": "text", "content": RUBRIC},
            "max_iterations": 5,
        },
    ],
)
```